**Prompt cache risk when editing top-level effort**

Changing the top-level `output_config` effort value from one Claude API request to the next puts the prompt cache at risk, since all of it or some of it can be invalidated. An approach that leaves prior content intact avoids this, because the cached prefix remains a match. For that reason the recommended choice is to set the level with a `system` message in `messages`, using the beta feature called per-message effort on models that support it.